**Q: I keep seeing "MCP" mentioned next to Claude. Is that a Claude feature, some third-party plugin, or what?**

MCP stands for Model Context Protocol, and it is an open standard that Anthropic created. Its purpose is to let AI applications connect with tools and data sources. It is neither a third-party plugin nor a single feature inside the Claude apps. It is a protocol with an open specification, published at modelcontextprotocol.io. Claude uses it for connectors: a developer builds an MCP server, a program that exposes capabilities over the protocol, and a person who adds that server to Claude gets a connector. The standard addresses AI applications in general, with Claude as one example of an assistant that uses it.